# Troubleshooting Claude Code behind a proxy

**Symptom: the custom proxy sees no trace context.**
W3C trace context travels in a `traceparent` header. When `ANTHROPIC_BASE_URL` points at a custom proxy, turn propagation on:

```bash
export CLAUDE_CODE_PROPAGATE_TRACEPARENT="1"
claude
```

Tracing also has to be active (traces are a beta feature). With both in place, Claude Code attaches `traceparent` to model requests from your conversation and from subagents, and to MCP requests over `http` and `sse`. It also sets a `TRACEPARENT` environment variable for some local commands, such as Bash, PowerShell and hook commands.

**Symptom: hostnames should be looked up by the proxy, not by the caller.**
Proxy-side DNS resolution is opt-in. Set `CLAUDE_CODE_PROXY_RESOLVES_HOSTS` to `1` to allow the proxy to handle it:

```bash
export CLAUDE_CODE_PROXY_RESOLVES_HOSTS="1"
claude
```

Placement matters when Claude Code is embedded in another platform. If `CLAUDE_CODE_PROVIDER_MANAGED_BY_HOST` is set, the DNS variable belongs in the environment of the process that starts Claude Code.

**Symptom: the `ANTHROPIC_BASE_URL` in my settings file has no effect.**
Find out whether Claude Code is running inside a host platform that manages model provider routing for it. Those hosts set `CLAUDE_CODE_PROVIDER_MANAGED_BY_HOST`. While it is set, Claude Code passes over endpoint, authentication and provider-selection variables in settings files, among them `ANTHROPIC_BASE_URL`, `ANTHROPIC_API_KEY` and `CLAUDE_CODE_USE_BEDROCK`. The behavior is intended, because it keeps user settings from overriding the host's routing. Editing the settings file again won't change where requests go.